# Strategic Fit Analysis in S&P Global's Corp Dev Tear Sheet

The S&P Global plugin in the anthropics/financial-services repository contains a tear-sheet skill that produces short company profiles. Its Corporate Development (Corp Dev) variant is written for an internal team weighing an acquisition. The reference file for this variant, `corp-dev.md`, calls Strategic Fit Analysis "the signature section of the Corp Dev tear sheet." It is required, may not be skipped or compressed, and draws on Business Relationships data from S&P Capital IQ to map where target and acquirer overlap or complement each other.

The analysis has three buckets. Each must contain reasoning about what an overlap or complement means for a deal. A line such as "Customers: Microsoft, JPMorgan, Google" with no context is described as useless.

**Customer Overlap** asks whether the target's customers also buy from the acquirer or from the acquirer's industry. Shared customers cut both ways: cross-selling becomes easier, but channel conflict becomes a risk. Claude is told to name the shared relationships and explain what follows from them.

**Technology / Product Complement** asks whether the target fills a gap in the acquirer's portfolio, what its tech stack looks like, and who its technology vendors are. Where the target already uses the acquirer's technology, Claude is to explain why that is a strong integration signal.

**Competitive Displacement** asks whether the target is a competitor, or whether buying it takes a competitor out of the market. This bucket names the target's key competitors and explains how the competitive landscape would change once the acquisition is complete.